# Decision Guide: Shaping a FHIR Search

This guide is for developers working with the fhir-developer skill of Anthropic's Claude for Healthcare plugin, published in the GitHub repository anthropics/healthcare. The skill handles FHIR API development, and its pagination reference answers the following design questions.

**Can a search endpoint skip pagination?** It cannot. The reference requires every search result to support pagination, meaning delivery in pages, and to come back as a Bundle, a wrapper resource that includes navigation links.

**Does the page size matter to the caller?** If so, send `_count`, which sets the number of results per page. Leaving it out hands the choice to the server, since the default is server-defined and often falls in the range 10-100.

**Is a particular order needed?** Use `_sort` with a field name, and put `-` in front of the field for descending order. In `_sort=-date,name`, the prefix is on `date`, so that field sorts descending.

**Are related resources needed too?** The answer depends on which way the reference points:

- When the wanted resources are the ones being referenced, choose `_include`, for example `_include=Observation:patient`.
- When the wanted resources are the ones that reference the searched resource, choose `_revinclude`, for example `_revinclude=Observation:patient`.

**Which systems is the plugin meant for?** Claude for Healthcare is experimental and provided as-is for evaluation against test or sandbox systems. It is not a medical device, and it should not drive patient-care or coverage decisions without qualified human review.